**Are compliance group IDs numbers?**

*I set up an integer column for the group ID before looking at real output from the Claude API's List Compliance Groups endpoint. I figured IDs would be numeric, like in most of our internal systems. Will that work?*

An integer column won't hold them. The `id` of a group returned by `GET /v1/compliance/groups` is a string, described as a tagged ID. Anthropic's example response shows this value:

```json
{
  "id": "rbac_group_012rppKaSVsmTo6NqRDXQXNF",
  "name": "Engineering Team"
}
```

Store the identifier in a text column. The `id` is separate from the group's `name`, a string such as "Engineering Team", and from the role IDs listed in the group's `roles` field.